`otelHeadersHelper failed; telemetry is not being exported.` is a warning that Claude Code shows as a notification in the terminal interface, once per interactive session. It fires when the `otelHeadersHelper` script, which supplies OpenTelemetry export headers, fails or prints output that doesn't meet the script requirements. As long as the script keeps failing, exports fail and the telemetry backend receives nothing from the session. An example:

```text
otelHeadersHelper failed; telemetry is not being exported. See /status: exited 1: token service unreachable
```